The `Configure` link appears in the footer of Claude's replies in Slack when a team uses Claude Tag. It lets channel members who belong to the Claude organization change that one channel's `How Claude participates` choice, its instructions and its plugins. Two exceptions apply: Grid-shared channels have no `Configure` link, and an Owner or a Claude Tag admin can block member edits to the page.